**Something odd in my logs: one conversation gets `thread_not_found`, I rebuild the thread, and the very next turn gets `thread_not_found` again, forever. How do I break the loop?**

Remember whether the last reply came from a replay. On Claude Messages API message threads (beta `message-threads-2026-08-12`), a replay resends your full history in a new create request. If the continue request right after a replay returns `thread_not_found` again, treat it as a conversation the API can't store. Stop threading it, or you will build a new thread on every turn.

In Python, keep a `replayed` flag. After a create succeeds, set `replayed = previous_id is not None`, where `previous_id` is the stored latest response id. After a continue succeeds, set it to `False`. When you see `thread_not_found` while `replayed` is true, send this turn and all later ones without `thread`.